**Q: Brand-new vendor, no history. Does the privacy-legal dpa-review memo just leave out the prior-work part?**

No. When the dpa-review skill in Anthropic's claude-for-legal repository finds no prior output, as happens with a new counterparty or a new processing activity, it tells Claude to say so explicitly in its review of the Data Processing Agreement (DPA). The skill gives this wording: "No prior triage or PIA on this counterparty in outputs folder". The purpose of the statement is to let the reviewing attorney know that the check for earlier work ran.